An HTTP 400 response to a service account role change in the Claude API can come from the state of the workspace itself: archived workspaces return 400. Someone who sends a valid `workspace_role` such as `"workspace_developer"` and still receives that status should check whether the target workspace is archived. This behavior belongs to Update Service Account Workspace Member, an endpoint of the beta organization API.